A developer choosing OAuth scopes for Zoom IM directory groups might expect them to begin with `team_chat:`, since the endpoints are grouped under Team Chat. The Zoom plugin in Anthropic's knowledge-work-plugins repository (`partner-built/zoom-plugin`) shows otherwise in its endpoint-to-scope reference, which is sourced from Zoom's developer documentation. No scope without a suffix is given for these endpoints; each comes in an `:admin` and a `:master` version, as in this pair for listing groups:

```
contact_group:read:list_groups:admin
contact_group:read:list_groups:master
```

The prefix for all IM Groups endpoints is `contact_group:`.